**Q: We want faster, cheaper embeddings for a multilingual help center. If we go with the "lite" Voyage 4 model, do we give up input length or vector size options?**

You give up neither. Voyage AI's three latest-generation general-purpose text embedding models, `voyage-4-large`, `voyage-4` and `voyage-4-lite`, share the same limits: a 32,000-token context length and an embedding dimension (the length of each vector) of 1024 by default, with 256, 512 and 2048 available.

The difference is what each one is optimized for. `voyage-4-lite` targets latency and cost, which matches your stated goal. `voyage-4-large` delivers the best general-purpose and multilingual retrieval quality. `voyage-4` is also optimized for general-purpose and multilingual retrieval, and it balances quality with efficiency.